To propose a topic or question for a Model Context Protocol (MCP) meeting on financial services, a person replies in a Discord thread. Before every meeting, the Facilitators ask for suggestions in a thread in `#financial-services-ig`, where replies are open to everyone. The group working this way is the Financial Services Interest Group (FSIG), which modeled its Discord-first method on the approaches of the MCP Security and Authorization Interest Groups.